**Modifier-click on URLs and file paths**

`Cmd`-click on macOS, or `Ctrl`-click on Linux and Windows, opens a URL or file path in Claude Code's fullscreen rendering, a research preview of the CLI. When Claude Code handles the click, a file path from tool output opens in your file manager with that file selected. Linux and WSL add a requirement: the file manager must provide the `org.freedesktop.FileManager1` D-Bus interface, and without one, clicking a file path opens nothing.